**Delete before you add**

When Claude Fable 5.1 says too little between tool calls, the tempting fix is a new instruction requesting updates. Two steps come earlier. Confirm that the client receives progress updates, then read the system prompt for leftovers aimed at earlier models that reported frequently. A sentence such as "hold all findings for the final response" works against the goal and should be taken out first. This step is the audit for instructions that suppress narration.